**Q: I've used question banks that only mark you right or wrong. Does the law-student plugin's bar skill just score answers the same way?**

No, it asks for more than a score. After each answer, the `bar-prep-questions` skill in Anthropic's claude-for-legal repository tells Claude to explain why the answer was right or wrong and to track patterns in the student's misses. There is a further instruction for questions where the rules differ by jurisdiction. If the Uniform Bar Exam (UBE) or majority rule diverges from the rule in the student's own jurisdiction, Claude is told to explain that split explicitly in the answer.